**Manual admin consent restores revoked Microsoft 365 permissions**

The manual admin consent steps for Claude's Microsoft 365 connector also serve to bring back a revoked Microsoft Graph permission. An Entra administrator visits the `adminconsent` URLs again, inserting the organization's tenant ID, first for M365 MCP Client for Claude and then for M365 MCP Server for Claude:

```
https://login.microsoftonline.com/{your-tenant-id}/adminconsent?client_id=08ad6f98-a4f8-4635-bb8d-f1a3044760f0
https://login.microsoftonline.com/{your-tenant-id}/adminconsent?client_id=07c030f6-5743-41b7-ba00-0a6e85f37c17
```

This adds back every permission the connector requests, write permissions included. Revoke again any that should stay removed.